A practitioner using Anthropic's AI Governance plugin (ai-governance-legal, in the claude-for-legal repository) can work at practice level only, with no client matter attached. That state is recorded in the practice-level CLAUDE.md, the plugin's practice profile, where the value of `Active matter:` becomes `none — practice-level context only`. Claude is instructed to get the user's confirmation for this. The command that does it is `/ai-governance-legal:matter-workspace none`, the `none` subcommand of the matter-workspace skill.